**`Scope` in try-with-resources around an Anthropic Java SDK call**

`Scope` is the type returned by `span.makeCurrent()`, and it is declared in a try-with-resources header when an Anthropic Java SDK call should run inside an application's own OpenTelemetry span. The SDK call, such as sending a session event, goes in the `try` body. The span is started beforehand from `tracer.spanBuilder(...)` and ended in `finally`.

```java
Span span = tracer.spanBuilder("summarize_issues").startSpan();
try (Scope scope = span.makeCurrent()) {
    // ... send the session event ...
} finally {
    span.end();
}
```